**When a network or ad blocker blocks the Zoom Video SDK script**

An ad blocker or a network can stop the Zoom Video SDK for Web from loading off its CDN. The Zoom plugin's web reference offers two responses. Its preferred one, for managed environments, is to allowlist the domain. Its fallback is a mirrored or self-hosted copy, on two conditions: doing so is permitted, and versions can be kept in sync, which means refreshing the copy as new SDK versions come out.

```bash
# Download SDK locally
curl "https://source.zoom.us/videosdk/zoom-video-1.12.0.min.js" -o public/js/zoom-video-sdk.min.js
```

The page then loads that local file instead of the CDN. The domain at issue in both cases is `source.zoom.us`.